**Q: What exactly does m5-onboard's `install_apps.py` change on the device?**

In the m5-onboard skill from Anthropic's cwc-makers plugin, `install_apps.py` does three things to an M5Stack device:

1. It pushes a directory of `.py` files into `/flash/` through the MicroPython REPL's paste mode, which accepts a multi-line block and then executes it.
2. It backs up `boot.py` as `boot_uiflow.py` before overwriting it. The buddy bundle ships no replacement `boot.py`, so installing that bundle leaves no such backup.
3. It writes the `boot_option` key in NVS (non-volatile storage) when the bundle ships a root `main.py`. The value is `boot_option=2`, which keeps UIFlow's own launcher from running so that `main.py` takes over the boot flow.